# Design note: why the Claude Cowork message sweep is live, merged and scheduled

The Slack and Teams message sweep is a Claude Cowork workflow of roughly 10 minutes, offered as a Claude Academy use case. Its input is unread Slack DMs and mentions, the Teams activity feed and the Gmail inbox. Its output is a list grouped by topic, with a drafted reply for each item that calls for a response. Three choices shape it.

**Live reads.** Claude reaches Slack, Teams and Gmail through connectors, which let it work directly with each tool. An exported file would capture an earlier moment. A live read shows what is unread right now.

**Topic as the unit.** The prompt tells Claude to group "by topic, not by app." A single conversation may be spread over a thread in Slack, a ping in Teams and an email, and an app-by-app list would show it three times. Grouped by topic it is one entry and gets one reply.

**A run that finishes before you start.** The sweep should be ready before you open Slack, which is the job of a scheduled task. You create one by asking Claude or by opening Scheduled in the sidebar. Once the sweep has been saved as a skill named `/message-sweep`, the request looks like this:

```text
Set up a scheduled task: run /message-sweep every weekday at 8:00am against Slack, Teams, and Gmail, and post the topic-grouped sweep with drafts to me as a Slack DM.
```

Each scheduled run uses your live connectors as well, so the morning DM reflects that morning's unread messages.